# Bearer Tokens, API Keys and Generated Headers Compared

Claude Code plugins can authenticate to a Model Context Protocol (MCP) server by sending headers. The authentication reference in plugin-dev's mcp-integration skill shows several variants, which differ in the header used and in where the value comes from.

| Variant | Example header | Where the value comes from |
|---|---|---|
| Bearer token | `"Authorization": "Bearer ${API_TOKEN}"` | Environment variable, such as `export API_TOKEN="your-secret-token-here"` |
| API key | `"X-API-Key": "${API_KEY}"`, `"X-API-Secret": "${API_SECRET}"` | Environment variables |
| Custom headers | `X-Auth-Token`, `X-User-ID`, `X-Tenant-ID` | Environment variables |
| Dynamic headers | Any headers the script prints | A `headersHelper` script |

The first three variants sit in the `headers` object of the server entry. Bearer tokens are the most common choice for HTTP and WebSocket servers. API keys are an alternative to them and often travel in custom headers, while some services define authentication headers of their own.

Dynamic headers suit tokens that change or expire. The entry sets `"headersHelper": "${CLAUDE_PLUGIN_ROOT}/scripts/get-headers.sh"`, and the script outputs JSON. In the sample below, the token command is a stand-in for real fetching logic:

```bash
#!/bin/bash
TOKEN=$(get-fresh-token-from-somewhere)

cat <<EOF
{
  "Authorization": "Bearer $TOKEN",
  "X-Timestamp": "$(date -Iseconds)"
}
EOF
```

For token-based authentication, the reference says authors should always document the requirements in the README. Its template lists the environment variables to set, the steps for obtaining a token, and the permissions that the token needs.